Nobody at a regional newspaper group can say how many Claude add-ons the newsrooms use. A developer keeps a shared spreadsheet of them, collects new builds by email, and fields requests to limit the sports desk's tools to the sports desk.

The group is on Claude Enterprise, so the Plugins API covers all three chores. As of December 14, 2026, when the API came out of beta, Claude Enterprise organizations could use it to:

- inventory their plugins, which replaces the spreadsheet;
- publish new plugin versions from their own pipelines, which replaces the emailed builds;
- control who can use each plugin, which answers the access requests.

New code doesn't need the `ce-plugins-2026-09-01` beta header. A request that leaves the header off must carry a valid `anthropic-version` header instead.